A pooled group budget in Claude Enterprise gives a whole group one shared monthly amount that every member draws from. It differs from a group spend cap, which hands each member the same individual limit. Admins should use the pooled budget when a team has a fixed budget but usage is uneven across its members, with some people spending heavily and others lightly.